**`-32001 Invalid access token` (Zoom MCP error)**

`-32001 Invalid access token` is an error code listed in the `zoom-mcp` skill of the partner-built Zoom plugin for Claude. The skill gives it three possible meanings: the token has expired, it is malformed, or it lacks required scopes. The fix is to refresh the OAuth token and verify the MCP-specific scopes, which the skill notes are not the same as Zoom's older broad REST scopes.